`TracedBrowser` is a Python tracing hook for the Anthropic SDK's beta browser toolset. It subclasses the driver `MyBrowser`, overrides `execute`, logs the call ID, and alters the result for `get_page_text` only. `log` and `redact` are your own. Disable unserved members with `configs`, because this override makes every member count as implemented.

```python
class TracedBrowser(MyBrowser):
    def execute(self, context, name, input):
        result = super().execute(context, name, input)
        call_id = context.tool_use.id if context.tool_use else "-"
        log.info("%s %s", call_id, name)
        return redact(result) if name == "get_page_text" else result
```